Controlling a web browser through the Model Context Protocol, usually abbreviated MCP, is the purpose of one of the plugins listed in the Claude marketplace. The plugin uses Chrome DevTools to operate the browser. It is called Kapture Browser Automation, and its listing has the address claude.com/marketplace/plugins/kapture-browser-automation.